**Worked example: does a `hillclimb` search pay for itself?**

`hillclimb` is a command of the Claude API skill that searches effort, model and prompt changes against an evaluation set. The search costs money, so the saving has to be weighed against that bill. Anthropic's two searches on tau2-bench retail, a conversational agent benchmark, give one case on each side.

*First search, the saving.* It began with Claude Opus 5 at default effort, which passed 76.0% of held-out tasks at $0.142 USD a task. It ended with Claude Sonnet 5 at `low` effort plus one cost-neutral prompt edit, passing 74.3% at $0.055 USD. That is 61% cheaper, with the pass rate inside a 2-point band fixed before the search. Those per-task costs include the simulated user. Counting the agent's tokens alone ($0.135 USD and $0.047 USD per task), 10,000 conversations a month cost about $1,350 USD before and $470 USD after.

*First search, the bill.* Evaluation runs cost $179 USD and the search's own tokens cost $228 USD, which adds up to $407 USD. The monthly difference is about $880 USD, so at that volume the first month covers the search.

*Second search.* This one started from Claude Sonnet 5 at default effort with prompt caching on, at 79.5% and $0.062 USD. It used about 19 evaluation runs and $120 USD, and it kept no change. Effort at `low`, two prompt edits, and both together each scored 77.2%, below the 78.9% floor. Their savings of 10% to 14% also missed the 15% cost gate, the saving that search required.

A budget for `hillclimb` should therefore allow for a result of "change nothing". The command shows its plan after four questions and spends only after approval, so that is the moment to compare expected cost with monthly volume.